**Q: I came across a `quickdesign` skill in the anthropics/claude-plugins-community repo on GitHub. What does it let Claude do?**

The `quickdesign` skill teaches Claude how to plan and carry out AI media generation using the `quickdesign` command-line tool. That CLI wraps the models QuickDesign hosts: Seedance 2.0 in its R2V (reference-to-video) and I2V (image-to-video) forms, Kling, Sora 2, Nano Banana, GPT Image, and video upscale. Because the CLI handles the plumbing, a Claude session can produce videos and images straight from Bash without managing API keys, polling for results, or uploading files to storage. The skill supplies the planning side: which model to choose, how to write prompts, and when to stop for the user's approval.